A business owner who wants to check on company finances by asking an ordinary question, instead of opening a spreadsheet or logging in, can do so through Claude. The figures in Claude's reply come straight from the owner's FreshBooks account. The integration that makes this possible is the FreshBooks connector, which appears in the Claude marketplace at claude.com/marketplace/plugins/freshbooks, and its listing promises "clear, accurate answers".